**Hill-climbing and eval size for Claude apps**

Hill-climbing means improving a Claude-powered application over repeated rounds of change, each scored on the same eval. It adds a requirement on the eval's input set. Reviewability, the number of cases a person can read, is no longer the only guide to size. When the developer already knows that hill-climbing will follow, the set should be sized against the change they hope to detect, so that the eval can actually resolve that change.